# Five Wrong Assumptions About Claude Tag Credentials

Habits from other integrations can mislead people who configure Bundle credentials in the Claude Tag API, a beta limited to Claude Enterprise organizations.

**"No password means leaving the field out."** The `basic` type sends HTTP Basic authentication and requires both `username` and `password`. For a service that wants its API key in `username` and nothing else, send `password` as an empty string.

**"A username is safe to echo back."** The API treats a `basic` credential's `username` as secret, along with its `password`, and drops both from responses. It also drops each header's `value` for a `bearer` credential and `key` for a `gcp_service_account_key` credential. Fields that aren't secret, such as a header's `name` or a Google credential's `scope` and `subject`, are returned.

**"Claude's own `Authorization` header survives if the credential uses another header."** It doesn't. A match with a `bearer`, `basic`, `gcp_service_account_key` or `oauth2_jwt_bearer` credential makes Claude Tag remove that header, whichever header the credential uses.

**"Google's token host must be allowed."** For `gcp_service_account_key`, Claude Tag fetches the access token from Google and adds it to Claude's request. The `allowed_hosts` list is for the Google API hosts that Claude calls, such as `storage.googleapis.com`.

**"Setting `subject` is enough to act as a user."** In a `gcp_service_account_key` credential, the optional `subject` takes a Google Workspace user's email address, and Claude then acts as that user instead of as the service account. It depends on the service account having domain-wide delegation, which only comes from a Google Workspace administrator's grant.